**Enterprise-Managed Authorization in MCP Inspector Client Settings**

**Enterprise-Managed Authorization** is a group of fields in the Client Settings of the MCP Inspector web client. It describes the enterprise identity provider (IdP) with three values: **Issuer**, **IdP Client ID** and **IdP Client Secret**. Because Client Settings is install-level, these values are shared by every server, but filling them in does not switch a server over. Each server opts in from its own OAuth Settings. The IdP client secret is kept in the secret store rather than in `client.json`.